# Worked example: scanning a large repository one area at a time

Priya maintains a large repository and has the Claude Security plugin installed in Claude Code. A codebase scan can use a lot of tokens, and the cost rises with repository size, scan effort (how deep the scan goes), and the model. Her levers for spending less are a smaller area, `low` effort, or a different model chosen before starting. She pulls the first one.

**Scope and depth.** The plugin offers focused scopes such as the API layer or the authentication code, and the run sizes itself to the selection. Priya starts with the API and names the effort in her request:

```text
/claude-security scan my public API code at high
```

For branch changes, the equivalent is `/claude-security scan my branch at high`.

**System facts.** A scan can take typed notes or up to 10 named files from the scanned folder, either in the request or when it asks. Priya names `docs/arch.md` when asked, having first confirmed that it is accurate, because a wrong statement can hide a vulnerability. She wants patches afterward, so she committed that file beforehand instead of stashing it.

**Results.** A `CLAUDE-SECURITY-<timestamp>/` directory appears in the folder where she started Claude Code. In `CLAUDE-SECURITY-RESULTS.md` she reads finding `F1` with its impact, exploit scenario, severity, confidence, and recommendation. `CLAUDE-SECURITY-RESULTS.jsonl` carries the same findings in machine-readable form, one JSON object on each line.

**Next area.** The report's coverage section states what was and wasn't examined. Priya uses it to confirm that authentication code was outside this run, then scans that area separately, which the plugin allows at any time.